An application that lets Claude call tools through the Claude API has five jobs. It must notice that a call is wanted, which it does by checking `stop_reason`. It must read what was requested, which arrives in `tool_use` blocks. It must return output, which goes in `tool_result` blocks. It must show which call each output belongs to, by matching `tool_use_id` to the call's `id`. And it must report failures, using the `is_error` flag. Together these five make up the tool-use protocol.